**How do I limit which skills my Claude Agent SDK agent can use? Also, is there a catch if I'm passing my own `tools` list?**

Use the `skills` option, which controls what the main agent can invoke. It takes one of three forms: `"all"` for every discovered skill, a list of skill names to allow just those, or `[]` to disable them all. In Python, with a skill named `code-review`:

```python
from claude_agent_sdk import ClaudeAgentOptions

one_skill = ClaudeAgentOptions(setting_sources=["project"], skills=["code-review"])
no_skills = ClaudeAgentOptions(setting_sources=["project"], skills=[])
```

The catch is real. When you also pass a `tools` list, put `"Skill"` in it so that Claude can invoke skills. Skills themselves, the markdown files holding knowledge and workflows, are still discovered from the filesystem through `setting_sources` (`settingSources` in TypeScript).